Admins and owners blocked by the IP allowlist (beta) can restore their own access from where they are, though it may take as long as 15 minutes to return. This works only when the checkbox that opens the settings page to any IP address is selected, and in Claude Enterprise only for an owner or primary owner. The fix is to disable the allowlist or add the current address with **Add it**, followed by **Save** and a confirmation. Reach the page in the Claude Console or claude.ai directly, or click **Open IP allowlist**.